**Worked example: reviewing an event with Mojo — Pocket Capture**

Suppose that an operator has just run a booth at an event and gathered leads with Pocket Capture, a product for field lead capture through QR codes, links and forms at events, booths and sites. The operator has added the Mojo — Pocket Capture connector to Claude, which makes the capture operation something to question in plain language. A session could run as follows.

1. The operator begins with the leads: "Who should I follow up with?"
2. Attention moves to one capture point: "How is the booth's QR code converting?"
3. A broader question follows: "Is adoption growing?"
4. The operator then checks the setup: "Is anything broken or going to waste?"

These four requests match the four topics that the connector's listing says a user can raise: follow-up, capture point conversion, adoption growth, and faults or waste in the setup.

Next, the operator wants something new for the following event and asks for a fresh capture form and another capture point. Here the connector proposes and stops. Its listing says that it never creates anything on its own, so the form and the capture point land in Pocket Capture as drafts. The operator reviews each draft and decides whether to approve it. By the listing's account, neither item goes live before the operator says so.